# Questions about repetition, retries and retention in Managed Agents workflow runs

A workflow in Claude Managed Agents is a program that an agent writes to run other agents, and each execution is a workflow run. Workflow runs are in beta.

**Can a workflow loop until the output is good enough?**
Yes. Inside a phase, which is a named stage of the run, the program can repeat work and pick its next step from what an agent returned. A draft can be sent back for revision until it passes a review or until a set number of rounds has been used.

**Is that loop the same as the retry after a failure?**
No. Repeating a step is the program's choice. The retry comes from the server, which usually runs a failed agent one more time on a new thread.

**Do the other agents wait during that retry?**
They don't. The rest of the run's agents keep working.

**What if the agent fails a second time?**
The program either handles the failure or lets it end the run. A handled failure can leave the run ending as `completed`. To learn about it, instruct the agent that the session runs to report what failed.

**How long do transcripts last?**
They persist until you delete them, because Managed Agents sessions are stateful resources.

**Are workflow runs covered by zero data retention (ZDR)?**
They aren't eligible for ZDR, with the exception of self-hosted Managed Agents under Legacy ZDR.